**Rereading earlier side-question answers in Claude Code**

Answers given earlier in Claude Code's side-question panel became browsable on July 17, 2026, with the 2.1.212 release. The panel could be reopened, it landed on the most recent exchange, and previous answers were available to look through from there. The way to reopen it was to type the command alone, with no question following it:

```
/btw
```